The first time Claude is used in a Slack Enterprise Grid workspace, the workspace is set up in Claude Tag automatically, while adding a connected Grid's workspace manually is turned down. That split is how Claude Tag read-only mode treats Grid workspaces when it's on. Making a brand-new connection to a workspace or Grid remains allowed for an organization owner. Only Claude Enterprise organizations have the Claude Tag API, which is in beta.